A chief operating officer has five minutes at a partners' meeting to explain how Claude's work at the firm would be kept in check. Anthropic's guide "The AI investment firm" names five controls that she can list. First, access follows existing permissions, and each agent gets only the access its task needs. Second, exact calculations such as limit checks, fee calculations and reconciliations run as deterministic code that can be tested and audited. Third, agents stay out of production paths, investigating execution problems with read-only access and proposing fixes as pull requests. Fourth, a person signs off before work goes to a client, gets filed or is acted on. Fifth, everything is recorded, with prompts and responses going to the firm's compliance archive.